Refreshes began failing for one beekeeper the day after she logged in again to a hive-inspection app with her Claude account. The backend saves a refresh token only when it has none on file, so it kept using her first one.

That behavior conflicts with how signing in with Claude (beta) treats repeat sign-ins. A sign-in connection is the lasting link between the app and her Claude account, made when she first approved offline access, the permission that lets an app keep its access. A later sign-in with offline access leaves the connection's ID as it was and gives the connection the new scopes, but it ends the earlier tokens. The token on file was therefore dead. The fix is to overwrite the saved value each time, so the app stores only the user's newest refresh token.